**Just got bumped to organization developer on Claude Platform. What new keys does that let me create?**

Organization developers, like organization admins, can create personal Developer API keys scoped to the organization. Such a key acts as you and works in the workspaces where your role allows API use, with each Claude API request naming its workspace. You can also create personal keys and legacy workspace keys in the default workspace. Nobody has to add you there, because the default workspace has no member list. For a new integration, prefer the personal key over the legacy type. Service account keys stay out of reach, as only organization admins create those, and an admin can turn key creation off on the Claude Console's Security page.